A brand protection manager learns that a competitor has launched a tool with a name close to his company's registered one. He wants to know what he would get back from a first-pass review. The trademark mode of the infringement-triage skill, in the ip-legal plugin of anthropics/claude-for-legal, can be started like this:

```
/ip-legal:infringement-triage "competitor launched a tool called APEXSEED in class 9 — we have APEXLEAF registered in class 9; likely confusion?"
```

The output is a factors table showing what cuts each way, followed by a "not a finding" conclusion line, because the skill never concludes and leaves the decision to an attorney. It ends with a routing suggestion matched to the enforcement posture in the practice profile, the configuration file that records whether the practice is aggressive, measured or conservative about enforcement.